**Non-streaming responses and omitted output**

Non-streaming responses from server-side fallback do not show everything that was paid for. Server-side fallback is the Claude API beta that retries a refused request on another model and returns a single response. When the first model declines partway through its output, the non-streaming response drops the partial text it had written. Dropping the text does not cancel the charge: that attempt is billed, omitted output included, at the prices of the model that declined.